**What extra fields does the attestation activity carry?**

*I'm writing a schema mapping for Security posture attestation events from the Compliance API Activity Feed. What's on them beyond the standard stuff, and can I split `control` on underscores to get a category?*

On top of the standard Activity fields, `org_security_control_attestation_updated` adds five fields, all strings: `control`, `action`, `status`, `previous_status`, and `review_date`. Some can be absent, as in this excerpt of a first attestation:

```json
"control": "directory_sync_enabled",
"action": "attested",
"status": "accepted_risk"
```

The `control` field identifies the security control that the attestation applies to; `oauth_conditional_access` is another example. Don't split it or derive meaning from its parts. Treat it as an opaque string that you store and compare whole.